**Q: New here. Can a fallback model get its own output limit, so a retry doesn't blow my budget?**

It can. With server-side fallback, the Claude API beta (header `server-side-fallback-2026-07-01`) that retries a refused request on another model, each entry in the `fallbacks` field can carry settings for its own attempt. Two of them limit what that fallback model writes: `max_tokens` and `output_config.effort`. Set either one on the entry you want to cap, for example:

```json
"max_tokens": 1024
```

Because each attempt is billed at the prices of the model that ran it, limiting what a fallback model writes caps what that attempt spends on output.